With an agent and an environment already created, a code review run in Claude Managed Agents still needs something that ties them together, carries a readable label and has the material to work on mounted. One Python call covers all of it: `client.beta.sessions.create`. The label goes in `title`, the mounted items in `resources`. Reuse the stored agent ID here; creating a new agent in the request path is discouraged.

```python
import os

repo = {
    "type": "github_repository",
    "url": "https://github.com/owner/repo",
    "mount_path": "/workspace/repo",
    "authorization_token": os.environ["GITHUB_TOKEN"],
    "checkout": {"type": "branch", "name": "main"},
}

session = client.beta.sessions.create(
    agent={"type": "agent", "id": agent.id, "version": agent.version},
    environment_id=environment.id,
    async_tools={"type": "enabled"},
    title="Code review session",
    resources=[repo],
)
```